**Briefing: how Pratham chose and measured Claude for exam grading**

*Subject:* evaluation practice behind the Anytime Testing Machine (ATM), the practice assessment system that the education nonprofit Pratham runs with Claude. All figures are those of the Claude customer case study on Pratham, which does not specify a model version.

*Choosing a model.* The decision came after Pratham ran evaluations across multiple models. Sravana Chandra, AI Lead at Pratham, said: "Claude did consistently well across tasks including question generation, checking the quality of generated questions, grading, and feedback. This, along with Anthropic's focus on safety and responsible AI, led us to choose Claude over other LLMs."

*Building a yardstick.* Pratham checked the model's evaluations against reference data approved by human experts. In Chandra's words: "We implemented an LLM-as-a-judge framework, benchmarking model evaluations against internally developed golden datasets that were manually validated by subject matter experts."

*Improving the grader.* The work with Anthropic was hands-on. For several months the two teams met once or twice a week, with the aim of calibrating every stage of the pipeline rather than simply integrating the model. Repeated prompt refinement and evaluation design lifted grading accuracy from about 30% to roughly 80%, meaning agreement with content experts on rubric-based scoring.

*Question quality.* Question generation has its own metric. The Claude-powered ATM achieved 90% accuracy in producing questions aligned to Bloom's Taxonomy, the educational framework for assessing everything from basic factual recall up to complex, higher-order reasoning.

*Reading the numbers.* The 80% figure concerns grading of student answers, while the 90% figure concerns the questions themselves.